On his first day at a new employer, Yusuf launched Claude Code and was asked to accept configuration from the company. Unsure what it was, he didn't approve it. Claude Code closed straight away, which looked to him like a crash, and left one line behind:

```
Managed settings were not approved; exiting without applying them.
```

This exit is deliberate. Managed settings are the settings that an organization supplies for Claude Code, and when they are not approved, Claude Code does two things: it leaves them unapplied and it quits. It does not carry on into the session without them. For Yusuf, the message identifies the missing approval as the cause, so there is no bug to chase. The thing to settle is whether he approves his organization's managed settings.